Step 1 of `marketing-monday`, the weekly growth briefing skill in Anthropic's Small Business plugin, triggers the `growth-pulse` skill and pulls every connector in one parallel batch. It produces five views: channel trend, funnel conversion, campaign return, product performance, and sentiment. Each view gets a status, and anything missing is marked "n/a" rather than silently dropped. The step has no approval gate, because in the skill's words, "Reading data is not an approval-worthy action."